Whether a tenant administrator in Claude for Government can change who holds an organization's Primary Owner role depends on billing. If the organization manages its own billing account (the pool of credits and seats behind it), the tenant administrator cannot give or take away that role. In any other organization the administrator can do both, and the place to do it is the Users page of that organization.